Priya runs marketing for a small skincare brand, and most of her paid traffic comes from short-video ads. Results have slipped, and she wants help looking over the whole setup: tracking, creative, spend, audiences and the product feed.

A plugin in the Claude marketplace on claude.com covers that range. It is called TikTok Ads Optimizer - Automations.app. According to its listing, it audits TikTok Ads campaigns, diagnoses Pixel and Events API, plans Spark Ads and creative tests, and reviews Smart+, budgets, targeting and catalog performance.

The plugin includes 11 agent skills, and the listing describes them as read-only, which suits Priya's goal of reviewing and planning. To get it, she opens the plugin's marketplace page and selects "Add to Claude", which opens in a new tab.